`BetaURLContext` and the URL string are the two arguments of a URL policy, the function that checks `navigate` addresses for Claude's beta browser toolset. Raising `ToolError` blocks the URL; returning nothing allows it. Python passes the function to the toolset constructor as `url_policy=`, TypeScript as `{ urlPolicy }`. With no policy the SDK checks no URL, and even with one, a clicked link or redirect can lead elsewhere. `is_allowed` below is your own check.

```python
def url_policy(context: BetaURLContext, url: str) -> None:
    if not is_allowed(url):
        raise ToolError(f"blocked: {url} is not on an allowed host")
```